**Say a job uses 10 million input tokens and 2 million output tokens. What's that on Claude Opus 5.5 versus Claude Fable 5.2?**

Claude Opus 5.5 costs $4 USD per million input tokens and $20 USD per million output tokens, so the job is $40 + $40 = $80 USD. Claude Fable 5.2 costs $8 USD and $40 USD, which makes it $80 + $80 = $160 USD. That assumes identical token counts and no prompt caching. Prompt cache reads don't follow the doubling: these two models both charge $0.20 USD per million tokens for them. Don't reuse that $0.20 for every model, because the cache read price differs by model.